A product manager sees green check marks on every test of her team's new tool and wants to ship it. Beta users, however, say that the assistant takes a long time to answer.

The Claude Cookbook "Tool evaluation" notebook (September 10, 2025; Python, Anthropic SDK, agent loop set to `claude-sonnet-4-6`) reports tool-call counts and durations next to correctness, because a right answer can hide an inefficient tool. Three tasks in its sample report, all run with a calculator tool, were marked correct:

| Task | Calculator calls | Duration |
|---|---|---|
| Sphere surface area | 7 | 20.41s |
| Population standard deviation | 10 | 28.69s |
| pH of a solution | 16 | 38.37s |

Accuracy alone would make these three look equal. She should read each task's Tool Calls and Duration fields along with the Correct mark, then open the agent's Feedback on the tasks with the highest counts.